**Is compaction pointless if my agent never fills the context window?**

*I run long agent tasks on the Claude API, and they usually fit. My understanding is that compaction only exists to stop overflow, so I can ignore it. Right?*

Preventing overflow is only one of its two jobs. Compaction, the beta Claude API feature that swaps older turns for a summary Claude writes on the server, does keep a long conversation or agent task inside the context window. It also keeps the active context small.

That second job matters even when everything fits, because response quality degrades as a conversation grows. An agent task that stays under the limit can still be carrying a long history, and compacting its older turns shrinks what stays active.